A security lead named Wen tried to cover every tool on her `github` MCP server with one line in a Claude Code settings file, `mcp__github(repo:x)`. At the next interactive start, the invalid-settings dialog listed her rule.

A parameter rule for an MCP tool must name one tool and a parameter. On loading a settings file, Claude Code skips whole-server rules such as `mcp__github(repo:x)`, tool-pattern rules such as `mcp__github__*(repo:x)`, and any MCP allow rule with parentheses. Wen rewrites hers as a deny rule for a specific tool, for example `mcp__github__create_pull_request(repo:acme-private*)`, and adds a separate rule for each further tool.

Skipped rules show up in two places: the invalid-settings dialog when an interactive session starts, and the output of `claude doctor`. MCP parameter rules in settings files also require Claude Code v2.1.352 or later.